Isolating a regulated function's settings in Claude Enterprise can be done without running a second organization. Pluto, the example company used by Claude Academy, wanted its five units to share a single rollout and a single usage pool, so it kept one organization. Inside it, groups follow the org chart, and an Engineering group cuts across units. The separation that regulated Payments & Trust needs comes from a dedicated group named payments-eng.